Tomorrow morning Luis may be called on without warning in Contracts, and he tends to freeze when a professor presses him. He has two needs: general practice at defending his reasoning, and preparation on the assigned case. The Law Student Plugin in Anthropic's claude-for-legal repository has a skill for each.

```
/law-student:socratic-drill [subject]
/law-student:cold-call-prep [case]
```

The first runs Socratic drilling on a subject: it asks, Luis answers, and it pushes back. It does not give the answer. The second prepares him for a cold call, the professor's unannounced questioning in class, by predicting the professor's questions about a case and drilling them. Both skills are deliberately built not to supply answers, because the plugin's approach is that students learn by doing. Luis puts Contracts in the subject slot and tomorrow's case in the case slot.